**Where do speed, spend and token counts go in an eval of a Claude app? I was going to sample them on a few cases and weight them into the main score.**

Change both parts of that plan. These are side-channel metrics, for example time per turn, cost per call and output tokens. Record the ones you've chosen on every case, whichever grader is judging quality. Keep them as their own columns next to the quality score, not folded into it.

When reporting, lead with absolute numbers:

```
19.8 s/turn, $0.031/call, 480 output tokens
```

Relative changes against a baseline come only after those figures.